Projects built with ProGuard or R8 can use the Anthropic Java SDK to call the Claude API, despite the SDK's use of reflection. Either tool should detect the SDK's keep rules and use them without manual setup, and a developer may copy the rules manually when needed. The configuration file containing them is published with the `anthropic-java-core` artifact.